**Blank console project, Claude C# SDK. Which `using` lines and which call do I need to request JSON that follows my own schema?**

The feature is called structured outputs. Import three namespaces, `System.Text.Json`, `Anthropic` and `Anthropic.Models.Messages`, create an `AnthropicClient`, and await `client.Messages.Create`. The raw schema goes in a `JsonOutputFormat`, which is the `Format` of the request's `OutputConfig`:

```csharp
using System.Text.Json;
using Anthropic;
using Anthropic.Models.Messages;

var client = new AnthropicClient();

var response = await client.Messages.Create(new MessageCreateParams
{
    Model = Model.ClaudeOpus5_6,
    MaxTokens = 1024,
    Messages = [new UserMessageParam { Content = "Which city? Our office moved to Lisbon." }],
    OutputConfig = new OutputConfig
    {
        Format = new JsonOutputFormat
        {
            Schema = new Dictionary<string, JsonElement>
            {
                ["type"] = JsonSerializer.SerializeToElement("object"),
                ["properties"] = JsonSerializer.SerializeToElement(
                    new { city = new { type = "string" } }),
                ["required"] = JsonSerializer.SerializeToElement(new[] { "city" }),
                ["additionalProperties"] = JsonSerializer.SerializeToElement(false),
            },
        },
    },
});
```

`Model.ClaudeOpus5_6` selects `claude-opus-5-6`. The JSON comes back in the response's text content block, which you deserialize yourself.